A team lead named Tomás wanted a short checklist for new hires, who kept getting stuck while preparing their Linux machines for the company's video product. He needed to know the right order of operations.

The Qt5 dependencies guide in the partner-built Zoom plugin (in Anthropic's knowledge-work-plugins repository) sets up Qt5 for the Zoom Video SDK on Linux in four steps. First, the developer extracts the SDK. Second, the bundled Qt5 libraries are copied into the SDK library directory. Third, unversioned symlinks are created, meaning links named without the `.5` suffix. Fourth, the library path is set.

```bash
tar -xf zoom-video-sdk-linux_x86_64.tar.xz
cd zoom-video-sdk-linux_x86_64
cp -r samples/qt_libs/Qt/lib/* lib/zoom_video_sdk/
cd lib/zoom_video_sdk
for lib in libQt5*.so.5; do ln -sf $lib ${lib%.5}; done
export LD_LIBRARY_PATH=$LD_LIBRARY_PATH:/path/to/lib/zoom_video_sdk
```

These steps use the bundled libraries because the Zoom SDK requires them, and the guide says not to install system Qt5.